**Matching cache strategy to traffic shape**

Bursty traffic on a long Claude API prompt has a weak spot: idle gaps longer than the cache's lifetime let the entry expire, and the next caller reads everything cold. Steady traffic lacks this problem, because each read refreshes the entry, and an additional warming call there would just be one more billed request. For the bursty case there are two options. One is a one-hour cache, and the other is a timer that resends the shared prefix, which is called pre-warming.